**Q: If a long-term Bedrock token gets refused on `bedrock-runtime` by our policy, is it dead for Claude's Messages API too?**

Not unless the policy names the second endpoint. A bearer token (AWS calls it an Amazon Bedrock API key) works on both Amazon Bedrock endpoints, and each has its own IAM action and condition key. Your current rule leaves `bedrock-mantle`, where Claude in Amazon Bedrock serves the Messages API, open to that token.

The administrator's policy needs one Deny statement per endpoint:

- For `bedrock-mantle`, deny `bedrock-mantle:CallWithBearerToken` with the condition key `bedrock-mantle:bearerTokenType`.
- For `bedrock-runtime`, deny `bedrock:CallWithBearerToken` with the condition key `bedrock:bearerTokenType`.

The gap works in reverse as well: a policy covering only `bedrock-mantle` leaves `bedrock-runtime` reachable.